Every time a new team starts on the Claude API, someone repeats the same Claude Console steps: invite each person, create a workspace, add members, check which API keys exist, and set up an identity for CI. Past a few teams the manual routine stops scaling, and it produces no record of what was done. Anthropic offers these controls, along with role changes and rate limit reads, as REST endpoints under `/v1/organizations`, known as the Admin API. Code that calls them can move into a provisioning script or a scheduled audit job without edits, though only organizations, not individual accounts, have access.